**Q: My understanding is that an advisor pays for itself, since good advice means the main model wastes fewer tokens. Does that hold for Claude Opus 5.5?**

It did not hold in Anthropic's measurement. In this setup the executor is the model doing the task and the advisor is a second model it consults. On Anthropic's internal agentic-coding benchmark, a Claude Opus 5.5 executor at `high` effort with a Claude Fable 5.1 advisor spent $1.36 USD per attempt on its own work. Claude Opus 5.5 with no advisor, also at `high`, spent $1.38 USD. That saving of about two cents sat against $1.55 USD per attempt for the consultations, so nearly all of the advisor's cost was added spend.